A computer science student building a study-group video app for iPhone has spent half an hour clicking through Zoom Marketplace, hunting for the address his app should contact to get permission to join a call. He cannot find it among the app credentials.

According to the Video SDK iOS reference in the Zoom plugin (partner-built, in Anthropic's knowledge-work-plugins repository), he is looking in the wrong place. The variable is `VIDEO_SDK_TOKEN_ENDPOINT`, which is required and names the token fetch endpoint used by the iOS app. Its "Where to find" entry reads "Your backend config".

The reference points to Zoom Marketplace only for `ZOOM_VIDEO_SDK_KEY` and `ZOOM_VIDEO_SDK_SECRET`. The token itself, `VIDEO_SDK_TOKEN`, is generated on the backend, so the student takes the endpoint from his own backend's configuration and sets `VIDEO_SDK_TOKEN_ENDPOINT` to it.